An IT administrator named Wen is asked to let Claude read the company's Gong data in team channels. She starts by hunting for an MCP server address to paste in, finds nothing to paste, and then wonders whether each salesperson should link Gong in their own claude.ai account instead.

Neither route describes the Gong connector in Claude Tag. This connector calls Gong's HTTP API. It isn't an MCP server, and it isn't a member's personal claude.ai connector. What Wen needs is an access key and access key secret from Gong, which she enters after going to **Organization settings > Claude Tag > Claude's connectors**, clicking **Add** and selecting **Gong**. Because Claude is calling an HTTP API, she should also add the Gong plugin from Anthropic's plugin marketplace, which lets Claude know how to call it.